The person who handles IT for a small advisory office linked the firm's systems last week and has seen them work. Today a status check reports that none are installed, and he is about to set everything up again.

The prospect-intake skill in Anthropic's Claude for Financial Advisors plugin anticipates this. It states that `ListConnectors`, the connector registry check, can answer "No installed connectors found" even in a session with several live, working connectors. In some clients, according to the skill, it renders a user-facing card and returns no data at all. The skill therefore says the registry can explain a gap but never establishes one, and an empty result means "unknown", never "nothing is connected". Claude is told to look for the tools first, in its own tool list or through `ToolSearch` where the session offers it, and to use what it finds there.